**Commands vs. agents in a Claude plugin: what's the difference?**

Commands are named actions. Agents are specialists that Claude can delegate to. Both can go into a plugin, the package people add once to bring a product or workflow into Claude, alongside an MCP connector, skills, or an MCP App. Pick a command when you want to offer a named action, and an agent when you want a specialist that Claude can hand work to. Neither is required, since a plugin takes its pieces in any combination. Chat, Cowork, and Claude Code each load different parts of a plugin, so check feature support across platforms before your design depends on either one.